**I can see `external_user_details` and `programs` are nested objects on a Claude API user profile. What keys live inside them?**

The example response for `GET /v1/user_profiles` shows both objects filled in like this:

```json
"external_user_details": {
  "account_status": "active",
  "country": "US",
  "email_hash": null,
  "entity_type": "business",
  "name_hash": null,
  "onboarded_at": "2024-11-02T08:15:00Z",
  "reference_id": "user_12345"
},
"programs": {
  "cyber": {
    "requirements": null,
    "status": "active",
    "tiers": {}
  },
  "efs": null
}
```

So `external_user_details` carries seven keys: `account_status`, `country`, `email_hash`, `entity_type`, `name_hash`, `onboarded_at` and `reference_id`. The `programs` object has two, `cyber` and `efs`, and `cyber` in turn contains `requirements`, `status` and `tiers`. Several of these values are null in the example, including `email_hash`, `name_hash` and `efs`.